**Q: Someone told me Claude Code didn't just make Anthropic's developers faster, it changed which tasks they take on themselves. True?**

Yes, that matches what Anthropic reports in its Enterprise AI Transformation Guide. The company says the impact of Claude Code extends beyond speed and has changed what its engineers are willing to tackle. Developers now go confidently into unfamiliar parts of the codebase to fix bugs or investigate incidents. Previously they would have delegated that work, because building enough context in code they did not know would have taken too long. Anthropic credits Claude Code with eliminating that time-intensive work of building context.